`aws-external-anthropic:Delete*`, used in a deny statement on Claude Platform on AWS, leaves `ArchiveEnvironment` unblocked. Wildcards also miss `ProcessEnvironmentWork`, which none of `Create*`, `Update*`, `Delete*` or `Archive*` matches. An AWS IAM policy that is supposed to stop every write route under `/v1/environments` therefore has to deny five actions:

```text
aws-external-anthropic:CreateEnvironment
aws-external-anthropic:UpdateEnvironment
aws-external-anthropic:ArchiveEnvironment
aws-external-anthropic:DeleteEnvironment
aws-external-anthropic:ProcessEnvironmentWork
```